**Questions and Answers: Location and Law in the Claude 4 Invite Sweepstakes**

*Could a Claude.ai user in New York enter Anthropic's 2025 Claude 4 Invite Sweepstakes?*
No. New York was one of three excluded US states, with Florida and Rhode Island. Residents of the rest of the United States met the location requirement.

*Which other places were included?*
In Europe, the list covered Austria, France, Germany, Ireland, Latvia, Serbia, Switzerland and the United Kingdom. It also named Argentina, Barbados, Bermuda, Japan, New Zealand, South Africa and South Korea. The sweepstakes was void where prohibited.

*Was living in a listed place enough?*
It was one of several conditions. A participant also needed a registered Claude.ai account and had to be at least 18 years old. Employees of Anthropic, PBC or its affiliates could not participate, and neither could their immediate family members.

*Where would an entrant in Germany bring a dispute about the Official Rules?*
In San Francisco, California. The state or federal courts located there have exclusive jurisdiction over disputes relating to the rules, and California law governs how the rules are construed and interpreted.

*What did entrants give up by entering?*
They accepted the Official Rules and agreed that Anthropic's decisions were final. They also waived claims and held Anthropic harmless for liability connected with participation or with the acceptance, use or misuse of a prize.

*Did that waiver apply fully to everyone?*
Not necessarily. Certain jurisdictions forbid limiting or excluding liability for incidental or consequential damages, so the limitation may not apply to an entrant there.